**Headers for Delete Skill**

*Delete Skill, Claude API. Which headers does it take? Mandatory or not?*

Two headers are defined for `DELETE /v1/skills/{skill_id}`: `anthropic-version` and `anthropic-workspace-id`. Each takes a string value, and the endpoint marks both as optional.

A curl call to the Claude API that sets the version looks like this:

```bash
curl https://api.anthropic.com/v1/skills/$SKILL_ID \
    -X DELETE \
    -H 'anthropic-version: 2026-10-21' \
    -H "Authorization: Bearer $ANTHROPIC_API_KEY"
```

That request leaves out `anthropic-workspace-id`. The example request for Claude Platform on AWS does send it, as `-H "anthropic-workspace-id: $ANTHROPIC_AWS_WORKSPACE_ID"`. The `Authorization` header above carries the API key and is separate from these two optional headers.